**Exam Season Questions About Claude for Education**

*How can Claude help me study?*
With a university-sponsored Claude for Education account, you can ask Claude for practice questions on course material, study guides, flashcards, simpler explanations of complex concepts and step-by-step explanations of problem-solving. It can also summarize notes, build to-do lists and study schedules, draft emails to professors or classmates, and outline presentations. An analogy or metaphor for a hard concept is another option. Don't use Claude to complete assignments that you're expected to do independently, and follow your university's academic integrity policies.

*Can I study from my phone?*
Yes. The iOS app is in the App Store and needs iOS 17.0 or later. The Android app is in the Google Play Store and needs Android 8.0 Oreo or later. Log in with the university account you use on the web. The mobile apps add photo analysis and voice dictation.

*Will the chat I started on my laptop be there?*
It will. Web, desktop and mobile all synchronize your conversations, so you can pick up on one device where you stopped on another.

*Could I run out of messages?*
A usage limit applies, although the plan allows more messages per day than individual plans. The limit varies with message length, attached files and conversation length, and Claude warns you about remaining messages before you reach it.

*What happens when Claude is busy?*
The plan includes priority access in high-traffic periods, along with the newest, most advanced Claude models. Your university may have customized some features.